Repeating the server details on each call versus stating them on an agent is the difference between Claude's two ways of using remote Model Context Protocol (MCP) servers, both in beta. Declaring the servers on the agent is how Claude Managed Agents does it. Sending them with every request is how the Messages API does it, and there the server list alone is not enough: the `tools` array needs an entry that matches the server, such as this one for a server named `example-mcp`.

```json
{"type": "mcp_toolset", "mcp_server_name": "example-mcp"}
```

The server list itself goes in `mcp_servers`, and the feature is the MCP connector.